**Q: I already did the user-messaging quick start in the Zoom Team Chat skill. The bot one is the same four steps, right?**

No, it has five steps, and most of them differ. In `build-zoom-team-chat-app`, the Team Chat skill of the partner-built Zoom plugin for Claude, the Chatbot API path for interactive bots goes in this order. First, confirm with the API Selection Guide that the Chatbot API is the right choice. Second, get credentials through Environment Setup, which for a bot include the Bot JID (a JID is an identifier in the format `user@domain` or `channel@domain`). Third, read Webhook Architecture to understand webhook events. Fourth, build a first bot from the Chatbot Setup example. Fifth, use the Message Cards Reference to create rich messages.